Which version number did an update produce? In Claude Managed Agents, an update that changes an agent creates a new version, and the answer comes back with the update call itself. A Go program using the Anthropic Go SDK's beta namespace keeps the object returned by `client.Beta.Agents.Update`, confirms that the call succeeded by testing `err`, and only then prints the integer found at `updatedAgent.Version`.

```go
updatedAgent, err := client.Beta.Agents.Update(ctx, agent.ID, anthropic.BetaAgentUpdateParams{
    Version: anthropic.Int(agent.Version),
    System:  anthropic.String("You are a helpful coding agent. Always write tests."),
})
if err != nil {
    panic(err)
}
fmt.Printf("New version: %d\n", updatedAgent.Version)
```